**Design note: what a rule-card decider can and cannot do**

**Setting.** In the Claude Cookbook's cost optimization guide (August 9, 2026), a Sonnet call decides auto claims from findings that Haiku subagents gathered. Its instructions come from `RULE_CARD`, a list of rules condensed from the underwriting manual.

**Request shape (Python SDK).**

```python
r = client.messages.create(
    model=SONNET,
    max_tokens=2048,
    thinking={"type": "adaptive"},
    output_config={"effort": "medium"},
    system=RULE_CARD,
    tools=terminal_tools,
    messages=messages,
)
verdict = next((TERMINAL[b.name] for b in r.content if b.type == "tool_use"), "NONE")
```

Here `messages` stands for one user message with the claim summary and findings. `SONNET` is the notebook's model constant, `terminal_tools` holds the final actions, and `TERMINAL` maps a tool name to a verdict. The first `tool_use` block determines the outcome, with `"NONE"` as the fallback.

**Choice: no forced tool call.** The decision must arrive as a tool call, which makes `tool_choice` tempting. With adaptive thinking on, however, a forced call suppresses the thinking pass. The design omits `tool_choice` and has the system prompt ask for exactly one action via the tools.

**Limit: the card is incomplete.** Preserving the thinking pass did not supply a rule that was absent from the prompt. In the saved run, the subagents correctly surfaced that an unauthorized driver was the policyholder's son living at home. The card contained the exclusion without the manual's exception to it, and the Sonnet decider denied a claim that the full manual would have approved. The fault lay in the card rather than in the Haiku subagents.

**Rejected remedy.** Writing that one clause into the card would satisfy the eval without solving the problem, since the manual has dozens of carve-outs and the next claim would meet another missing one. Condensing a manual to a rule list is where decomposition trades away accuracy.